The developer of a construction-bid estimator has been asked to get zero retention with a company-owned bucket on Claude Platform. She has looked for a request option to enable it and isn't sure where to begin.

Enterprise Frontier Safeguards (EFS), the beta Zero Data Retention offering for eligible organizations using Claude's most capable models, is obtained at the organization level. For an organization's own use, there are three steps:

1. Open the Programs page in the Claude Console at platform.claude.com/settings/programs. If **Enterprise Frontier Safeguards** isn't shown there, apply for it.
2. After Anthropic confirms that the organization is eligible, an Organization Admin accepts the terms from that same Programs page.
3. Follow the EFS setup guide for the platform in use.

If she isn't an Organization Admin herself, she needs one for the second step. Accepting the terms grants access only to organizations that don't process protected health information.